**`renew-cert` in the Docker Compose tunnel stack**

`renew-cert` is the setup component's command for renewing the proxy's server certificate in a Claude Enterprise MCP tunnel on Docker Compose. That certificate lasts 90 days, and the command renews it when 30 days or less remain. Substitute your deployment directory's path and run it once as a test:

```bash
cd /path/to/mcp-tunnel && docker compose run --rm -T setup renew-cert --output=dir:/data --renew-before=720h
```

On a new install, expect the log line `server certificate not yet due for renewal; skipping`.